Test plans for a dependency-audit agent reuse the model list from the team's Messages API integration, Claude Mythos models included. The agent runs on Managed Agents on the Claude API, and the tests cover turns that end because a safety check declined the work.

The Managed Agents list is shorter, and its status differs. On the Claude API, classifier refusals in Managed Agents are in beta for nine models: Claude Fable 5.2, Claude Fable 5.1, Claude Fable 5, Claude Opus 5.6, Claude Opus 5.5, Claude Opus 5, Claude Sonnet 5.6, Claude Sonnet 5.5 and Claude Haiku 5.5. No Claude Mythos model is on it. For the nine, a refusal ends the agent's turn and the session goes idle. The tests should treat a turn as refused when the idle event's `stop_reason` or `stop_details` has the type `refusal`.